**Trying to time how long each subagent is busy. Which events mark start and stop, and will the stop event say why?**

Use two events from the session stream of your Claude Managed Agents (beta) multiagent session. `session.thread_status_running` reports that a thread started activity, so start the clock there. `session.thread_status_idle` reports that the thread is awaiting input or has paused at the budget that all of the session's threads share. Both carry `session_thread_id` and `agent_name` for matching them up.

The idle event also has a `stop_reason`, in the same shape as `session.status_idle.stop_reason`. You have to inspect it to learn why the thread stopped, since the event name alone doesn't say. A value of `budget_reached` means the shared budget paused the thread, so record that reason next to the duration.